# Code review: a tool search request loop in Python

This review covers code that uses the Anthropic Python SDK with `claude-opus-5-6` and the Claude API's tool search tool (Claude 4.5 and later models). Tool search lets Claude discover tools marked `defer_loading`, which stay out of context until found. In the excerpt, `catalog` is the application's list of tool definitions and `history` is its message list.

```python
search_tool = {
    "type": "tool_search_tool_regex_20251119",
    "name": "tool_search_tool_regex",
    "defer_loading": True,
}
deferred = [{**tool, "defer_loading": True} for tool in catalog]

first = client.messages.create(
    model="claude-opus-5-6", max_tokens=2048,
    messages=history, tools=[search_tool] + deferred,
)

# ...results appended to history for every srvtoolu_ and toolu_ ID...

second = client.messages.create(
    model="claude-opus-5-6", max_tokens=2048,
    messages=history, tools=[search_tool],
)
```

**Comment 1: remove `defer_loading` from `search_tool`.** The tool search tool itself must never be deferred.

**Comment 2: stop deferring the whole catalog.** Leave the flag off the 3–5 most frequently used tools so that Claude can call them without a search.

**Comment 3: the second request drops definitions.** Deferral decides what Claude sees in its context window, not what the request carries. Every request needs every full definition in `tools`, deferred ones included, because the API uses them server-side to search and to expand `tool_reference` blocks (pointers to discovered tools). Pass the same array to both calls.

**Comment 4: only one kind of ID gets a result.** A `srvtoolu_...` ID belongs to a `server_tool_use` block, which is Claude's call to the search tool. That search runs on Anthropic's servers, so never send a `tool_result` for it; the API rejects such a request. A `toolu_...` ID, such as `toolu_01XYZ789`, belongs to a regular `tool_use` block calling a discovered tool, with `stop_reason: "tool_use"`. Run that tool and return its `tool_result` the way standard tool use requires.